**Inspecting telemetry export settings without changing them**

An inventory tool that only looks at telemetry destinations on Claude Platform on AWS makes three kinds of call, and each needs an account-scoped IAM action granted on `Resource: "*"`. Enumerating destinations with `GET /v1/organizations/telemetry_destinations` takes `ListAccountTelemetryDestinations`. Fetching a single destination with `GET /v1/organizations/telemetry_destinations/{id}` takes `GetAccountTelemetryDestination`. Listing that destination's workspaces with `GET /v1/organizations/telemetry_destinations/{id}/workspaces` takes `ListAccountTelemetryDestinationWorkspaces`.